**Q: I'm auditing our Claude Desktop policy. For the relaunch, re-check, installed-update and proxy keys, what else does each one pull away from local config?**

In Claude Desktop 18.19841.0 or later, each of these app-behavior keys in a managed profile makes the app take related keys from the profile alone, ignoring other sources:

| Key in the profile | Also taken from the profile alone |
| - | - |
| `installedUpdateEnforcementHours` | `installedUpdateEnforcementEnabled` |
| `relaunchEnforcementHours` | `configRecheckIntervalMinutes` |
| `configRecheckIntervalMinutes` | `relaunchEnforcementHours` |
| `egressProxyUrl` | `egressProxyPacUrl`, `relaunchEnforcementHours` |
| `egressProxyPacUrl` | `egressProxyUrl`, `relaunchEnforcementHours` |

A related key that the profile leaves out takes its default. Before 18.19841.0, most app-behavior keys formed a single group.